Parallelization in the Claude Agent SDK means that multiple subagents, which are separate agent instances spawned by the main agent, can run concurrently. Independent subtasks then finish in the time of the slowest one rather than the sum of all of them. A code review shows the pattern: `style-checker`, `security-scanner` and `test-coverage` subagents can work simultaneously instead of one after another.